**Odd result in my spreadsheet: cache reads on Claude Fable 5.2 and Claude Opus 5.6 both come to $0.20 per million tokens. Did I break a formula?**

The formula is fine. A prompt cache read is priced as a percentage of the model's base input price, and that percentage differs by model:

- **2.5%:** Claude Fable 5.2, Mythos 5.2, Fable 5.1, and Mythos 5.1
- **5%:** Claude Opus 5.6, Opus 5.5, Sonnet 5.6, and Sonnet 5.5
- **10%:** the standard rate, for models outside those two groups

Claude Fable 5.2 gives 2.5% of $8, which is $0.20. Claude Opus 5.6 gives 5% of $4, also $0.20. The match doesn't extend across the lineup: Claude Sonnet 5.6 comes to 5% of $2, or $0.10. Keep the percentage as a per-model column.